Claude identity verification gives the user multiple attempts within the verification flow, so one unsuccessful try is not final. Most failures are resolved by retaking the photo in better lighting or by using a different government-issued photo ID. The user should also check the document itself and make sure that the ID is undamaged and clearly legible.